Members of a Claude Enterprise organization that has applied the HIPAA configuration can't use Cowork on their computers until an Owner acts. The Owner enables it under **Organization settings > Cowork**. The HIPAA configuration is the organization setting that brings local Claude Code and Cowork sessions under the Business Associate Agreement (BAA) with Anthropic, and the form of Cowork that the BAA then covers is Cowork in Claude Desktop.